# Design note: syncing Managed Agents definitions from CI

**Context.** A team stores its Claude Managed Agents (beta) agent definitions in version control, and a CI job applies them. The job is the owner of these agents. One of them delegates to others through a `multiagent` configuration.

**Leave `version` out of update requests.** Supplying the last-read `version` makes an update conditional and is the recommended default for interactive callers. A declarative apply loop that owns the agent is the case where omitting it fits, so the job applies updates unconditionally.

**Decide what each request contains.** Top-level fields that a request omits are preserved, which lets the job send only what it wants changed. It also means that deleting a field from the checked-in definition does not clear the stored value. An update that alters the configuration yields a new version. Archived agents are dropped from the sync, because the API rejects updates to them.

**Write arrays out in full.** For `tools`, `mcp_servers` and `skills`, whatever array the job sends replaces the stored one completely. To remove all skills from an agent, the job sends an empty array or null for `skills`.

**State every custom tool's policy.** Each custom tool in the definitions carries its `permission_policy` explicitly. On an update to an agent or to a session, a custom tool sent without that field falls back to `always_allow`. The same check applies if the job ever resends tools that it read from the API.

**Treat geo pins as a group.** The `subagents` and `workflows` settings each hold a `predefined_agents` list. The delegating agent and all agents in those lists have to share one `inference_geo` pin, or all go unpinned, so the job validates their definitions together.

Deployments on Amazon Bedrock work differently in some respects.